A museum's collections team runs a cataloging agent on its own server. After months with a minimal setup, the developer plans to add trace collection, staff login through the museum's identity system, and central storage for secrets. He wonders which new outbound connections will appear.

A self-hosted Claude Managed Agents server contacts these destinations only when they are configured:

- An OpenTelemetry collector.
- The identity providers listed for single sign-on.
- A secret manager or a key management service.
- The services that issue the server's credential for that secret manager or key management service.
- Any other service that the operator configures the server to call.

His plan therefore adds the collector, the identity provider and the secret manager. The entry that is easy to miss is the fourth: where a service issues the server's credential for the secret manager, that service belongs in his firewall rules as well.